**Q: Isn't fine-grained tool streaming something you switch on once for the whole request with a header? That's how our Claude Opus 4.5 integration does it.**

That approach is outdated for Claude Fable 5.2. When code moves from Claude Opus 4.5 or earlier, you remove the `fine-grained-tool-streaming-2025-05-14` beta header and enable fine-grained streaming tool by tool, on each user-defined tool that needs it. Deleting the header is only half of the step, so go through your tool definitions and decide which ones require the setting.

Two other beta headers leave at the same time: `effort-2025-11-24` and `interleaved-thinking-2025-05-14`.

While you're in the tool code, check how it reads the arguments that Claude sends. Tool input should go through a standard JSON parser.